**Launching the worker from your own code**

*We have our own orchestrator that starts a worker for Claude Managed Agents work items in our self-hosted environment. Anything extra to pass along before we attach memory stores?*

Yes: the work item's secret. A work item is what the worker claims in order to handle a session, and forwarding its secret is among the requirements for memory stores in self-hosted sandboxes (beta). Whenever code you wrote is what launches the worker, that code is responsible for handing the work item's secret on to the worker. The remaining requirements still apply as well: `ant` CLI 1.33.0 or later or `EnvironmentWorker` from the Python, TypeScript or Go SDK, a POSIX filesystem, and a writable `/mnt/memory`.